**Backflush check, second test: work orders against each other**

The second test of the backflush check, part of the `data-consolidate` skill in Claude for Manufacturing, compares production work orders with one another. It applies to each part and operation that has two or more closed work orders. Claude compares the run hours per unit across them, and if two or more are within about 1% of each other, every one of those rows is marked `probable_standard`, meaning the hours look posted rather than measured.